`background` is an optional frontmatter field for Claude Code subagents. Set to `true`, it keeps the subagent in the background even when Claude asks to wait for it. The field isn't needed just to start there, because custom subagents that Claude spawns from the main conversation already start in the background by default.

```yaml
---
name: repo-auditor
description: Audits a large repository and reports what it finds
background: true
---
```